The retail example in anthropics/commerce-agents can be started piece by piece instead of through its demo script. First run `npm ci` in `examples/`. Then start the API with uvicorn on port 8000, and run `npm run dev` in each web app directory: the storefront comes up on port 3000 and the merchant portal on port 3100.

```bash
uvicorn retail.api.main:app --app-dir examples --reload --port 8000
(cd examples/retail/storefront-web && npm run dev)     # :3000
(cd examples/retail/merchant-web && npm run dev)       # :3100
```